How does a Ruby upload tell the Claude Files API what kind of file it is sending? It states a MIME type, the label that describes a file's format, next to the data. A PDF is labeled `"application/pdf"` and a text file `"text/plain"`. In the Anthropic Ruby SDK, version 1.64.0 or newer and with no beta header, that label is the `content_type:` keyword of `Anthropic::FilePart.new`, and it follows the first argument, which is the item to upload. For a disk file that item is a `Pathname`, because a plain `String` is uploaded as content.

```ruby
require "pathname"

client.files.upload(
  file: Anthropic::FilePart.new(Pathname("minutes.pdf"), content_type: "application/pdf")
)
```